# Guiding Claude Code in a GitLab pipeline

Claude Code for GitLab CI/CD, currently a beta integration maintained by GitLab, runs Claude in pipeline jobs and returns the results through merge requests (MRs). A team shapes what Claude does in those jobs in two primary ways: with a `CLAUDE.md` file and with custom prompts.

The first, `CLAUDE.md`, is a file created at the root of the repository. It is the place for coding standards, security requirements and project conventions. Claude reads the file while a job runs and follows the rules that it finds there. The file should stay focused and concise.

The second is the prompt itself. The Claude Code command-line flag `-p` supplies instructions inline, directly in the command that the job executes:

```bash
claude -p "Review this MR"
```

Such a prompt carries instructions for one specific task. A pipeline is not limited to a single prompt, since each job can pass its own. One job can ask for a review, another for an implementation, and a third for a refactor.

The two mechanisms divide the work according to the kind of instruction. A rule about how the project names its functions is a convention, so it belongs in `CLAUDE.md`. A request to review the current MR describes a single task, so it belongs after `-p` in the review job. When that job runs, Claude takes its task from the prompt and the project's standards from the file.